**The "Manual-Only Command" example**

"Manual-Only Command" is the plugin-dev frontmatter reference's example of restricted invocation for a Claude Code slash command. It approves a production deployment. An HTML comment explains that human judgment is required, the argument `$1` is passed into inline bash, and the user confirms by typing "APPROVED".

```markdown
---
description: Approve production deployment
argument-hint: [deployment-id]
disable-model-invocation: true
allowed-tools: Bash(gh:*)
---

<!--
MANUAL APPROVAL REQUIRED
This command requires human judgment and cannot be automated.
-->

Review deployment $1 for production approval:

Deployment details: !`gh api /deployments/$1`

Verify:
- All tests passed
- Security scan clean
- Stakeholder approval
- Rollback plan ready

Type "APPROVED" to confirm deployment.
```